**Sealed Safety Data storage** is the workspace setting that picks the bucket for encrypted prompts, responses and model reasoning under Enterprise Frontier Safeguards, a beta on Claude Platform on AWS. New objects in that bucket usually signal that your selection took effect, with one exception. When a different workspace is already sending data to the same bucket, fresh objects under `slab/` or `safeguards-data/slab/` don't confirm the change. Ask your Anthropic account team before the new workspace receives real traffic.